**Q: Outside of selling, we write social posts, messages to existing customers and staff updates. What tone does the Brand Voice plugin's template suggest for those?**

The Tone-by-Context Matrix in the guideline template of Tribe AI's Brand Voice plugin for Claude Cowork has a row for each, rated on formality, energy and technical depth. Social media is low-medium formality, high energy and low depth, under the principle "Brevity and personality". Customer success is medium formality and medium depth, and its energy is listed as "Warm" rather than as a level; the principle is "Empathy and competence". Internal comms are the least formal, at low formality, with medium energy and a technical depth marked "Varies". Their principle is "Authentic, less polished".